**How do I switch on the sandbox for shell commands in Claude Code?**

Run `/sandbox` inside Claude Code and choose a sandbox mode:

```
/sandbox
```

That turns on Bash sandboxing, which puts operating-system limits on the shell commands Claude runs. It is off until you enable it. On Linux and WSL2, you need to install two packages first, and the "Set up Bash sandboxing" guide in the Claude Code docs walks through that step. The feature runs on macOS, Linux, and WSL2, so Windows users run Claude Code in WSL2 to use it.

Bash sandboxing isn't a security boundary. Anyone who can choose the commands Claude runs can get around it. To limit what Claude Code itself can reach, run it in a container or virtual machine.